Marguerite manages a dental office whose front-desk staff opened an AI tool for the first time last month. She found the checking habits in Anthropic's September 2026 report "How people check Claude's work" useful, but wondered whether the people studied resembled her beginners.

Mostly they did not. In the report's survey module (n=95), 63 of 95 respondents reported daily use, and 62 of 95 reported six or more months of experience with AI tools. The respondents were Claude Academy participants, and the report describes this level of use as well above the general population.

That makes the report a catalog of good practice from power users, which Marguerite can borrow ideas from. It is not a yardstick for her team: newer users' challenges are underrepresented, and the report makes no prevalence claims beyond its sample.